Where does the switch live that allows a slow custom tool to run while the client keeps talking to the agent? It isn't in the tool. An ordinary definition on the agent is left unedited, and the behavior is enabled at the point where a session for that agent is created. That division applies to async tools in Claude Managed Agents, a beta product: the agent carries the normal custom tool definition, and session creation turns the feature on.